**Comparison: Claude betas on AWS offerings**

Several AWS routes lead to Claude, and they differ in how a beta, an experimental feature enabled by name, gets switched on.

| Route | Where beta names go |
| --- | --- |
| Claude Platform on AWS | `anthropic-beta` header |
| Claude in Amazon Bedrock (`bedrock-mantle` endpoints) | `anthropic-beta` header |
| Amazon Bedrock InvokeModel API | `anthropic_beta` array in the request body |

InvokeModel is the exception. It doesn't read beta names from a header, and its body field uses an underscore where the header uses a hyphen. Each name occupies its own array element, shown here with placeholders:

```json
"anthropic_beta": ["feature1", "feature2"]
```

Claude Platform on AWS follows the header convention of the Claude API. It shares that convention with Claude in Microsoft Foundry and with both the Anthropic managed and Google managed versions of Claude Models on Google Cloud. The names themselves don't change between platforms that accept them, although a given platform may not accept a given beta.

A second AWS difference concerns memory stores. On the Claude API, endpoint-scoped betas need a specific header on every request: `managed-agents-2026-04-01` for the Claude Managed Agents endpoints `/v1/agents`, `/v1/sessions` and `/v1/environments`, `mcp-tunnels-2026-06-22` for `/v1/tunnels`, and `agent-memory-2026-07-22` for `/v1/memory_stores` with its sub-resources. On those memory store endpoints the memory header replaces the Managed Agents header, and sending the two together yields a `400` error.

Claude Managed Agents for Amazon Bedrock departs from that mapping. Its memory store endpoints take `managed-agents-2026-04-01`, so raw HTTP memory code moved there from the Claude API needs that value in place of `agent-memory-2026-07-22`.